Two warnings accompany the revenue figures in the sample ShopCo skill from Anthropic's `data` plugin. Gross Merchandise Value (GMV), computed as `SUM(order_total_gross)`, counts orders that may be cancelled or returned later. Net revenue is affected by returns arriving up to 90 days post-order, so the skill says to use `settled_revenue` for finalized numbers. These are the Caveats fields, which sit beside Definition, Formula and Source in each entry; only the GMV entry adds a Time grain field. The entries make up Key Metrics in the example skill generated by `data-context-extractor` for the fictional company.